Avoiding reliance on multiple vendors was a priority for Humach when it selected AI for customer experience management. A single model family able to cover multiple use cases fit that priority, and the Claude case study on Humach counts this as a significant advantage of Claude in Amazon Bedrock. The executive who stressed the need for one unified solution was Humach's COO, Kelly Uhlrich.